Axe Accessibility, the Deque plugin in the Claude marketplace, places accessibility work inside a coding agent's normal cycle. According to the plugin's listing, the agent "builds, tests, and remediates accessibility in the loop." The stated result is that accessibility is "never a separate, manual chore." These are the listing's own claims about what the plugin delivers.